**I'd have bet that Azure-hosted Foundry is the place where Claude Sonnet 5.6 lacks effort, since its list is so short. Did I guess right?**

You picked the wrong platform. Microsoft Foundry (hosted on Azure) lists just seven models for effort, but Claude Sonnet 5.6 is one of them. The gap is on Amazon Bedrock, where Claude Sonnet 5.6 is listed for effort only through Managed Agents and is absent from the Messages API list.

Every other cloud platform lists it for the Messages API: Amazon Bedrock (bedrock-runtime), Claude Platform on AWS, both Claude Models on Google Cloud offerings (Anthropic managed and Google managed) and Microsoft Foundry (hosted on Anthropic). Effort is the setting that trades response thoroughness against token use, passed as `output_config.effort` in Messages API requests.